Family-tree exports in a genealogy app sometimes run to many megabytes, so the developer wrote a helper that chops each file before Claude looks at it. She is on `text_editor_20250429` and wonders whether upgrading means rewriting her handler.

The upgrade is small. Claude Platform's text editor tool, which lets Claude view and modify text files, got its current version, `text_editor_20250728`, on July 28, 2025. That release fixed some issues and added an optional `max_characters` parameter, and it was otherwise identical to `text_editor_20250429`. The parameter controls truncation when viewing large files and is only compatible with `text_editor_20250728` and later versions. In the Python SDK:

```python
import anthropic

client = anthropic.Anthropic()

response = client.messages.create(
    model="claude-opus-5-6",
    max_tokens=1024,
    tools=[
        {
            "type": "text_editor_20250728",
            "name": "str_replace_based_edit_tool",
            "max_characters": 10000,
        }
    ],
    messages=[
        {
            "role": "user",
            "content": "Find and fix the malformed date in exports/family.ged.",
        }
    ],
)
```